**Q: Core inputs for the sample size calculation in the clinical-trial-protocol skill's template?**

In Section 9.2 of `FDA-Clinical-Protocol-Template.md`, part of Anthropic's anthropics/healthcare repository, the list of items to specify opens with five:

- the outcome measure used for the calculations, which the template says is almost always the primary variable;
- the test statistic;
- the null and alternative hypotheses;
- the Type I error rate, called alpha;
- the power level, for which the template gives 80% power as an example.

The 80% figure is offered as an illustration of a power level. Further required items follow these five, including the assumptions for each study arm and the calculation method.